**Q: Where does Anthropic's Clinical Trial Protocol skill look to work out what class a medical device is, and where does it check the rules behind that?**

The skill, found in the anthropics/healthcare GitHub repository, lists two resources under Classification in its table of FDA device regulations and databases. The FDA Product Classification Database is the one for determining a device's class and product code. For understanding the classification criteria, the table points to the regulation 21 CFR 860. The database is at https://www.accessdata.fda.gov/scripts/cdrh/cfdocs/cfPCD/classification.cfm, and the regulation is linked at https://www.accessdata.fda.gov/scripts/cdrh/cfdocs/cfcfr/CFRSearch.cfm?CFRPart=860.